The Message Batches API is not supported by Claude in Microsoft Foundry. It belongs to a group of unsupported features that also includes the Admin API, the Advisor tool, Claude Managed Agents, the Compliance API and the Models API. Outside such exceptions, Foundry supports most Claude features. To check a particular one, look at the **Availability** part of that feature's page, which shows whether Foundry supports it and with which hosting option.